**Reading the result of the Google Cloud connectivity check**

*Q: I'm new to this. I asked @Claude in a Slack channel to run the command below against our bucket to test the Claude Tag Google Cloud identity connection. What should a pass look like?*

```text
curl -sS -o /tmp/resp.txt -w '%{http_code}' https://storage.googleapis.com/storage/v1/b/example-reports
```

Look for two things together. The printed HTTP status should be 200, and `/tmp/resp.txt` should hold a JSON body whose `kind` is `storage#bucket`. That result confirms both stages of the connection. The token exchange worked, meaning your workload identity pool accepted Claude's short-lived identity token, and the API call worked, meaning Cloud Storage returned the bucket's metadata to the identity. Here `example-reports` stands for a bucket the identity can read.